**Which levels can a Claude Tag channel's on/off setting come from? I'm trying to work out why Claude is answering in a Slack channel I manage with Terraform.**

Look at `sources.enabled` on the `anthropic_beta_claude_tag_slack_channel` resource of the Anthropic Terraform provider. It is read-only, reports the settings level that `enabled` comes from, and has a nested attribute for each of six levels:

- `default`
- `slack_channel`, with a `slack_channel_id` starting with `slch_`
- `slack_default`
- `slack_grid_channel`, with Slack's identifiers for the channel under another workspace
- `slack_parent_channel`, with the parent's `slack_channel_id`, starting with `slch_`
- `slack_workspace`, with a `slack_workspace_id` starting with `slws_`

Claude is on when nothing sets `enabled`. To keep it off in the channel, put `enabled = false` in `settings`.